**"Claude could not start" on Windows**

"Claude could not start" is a launch message in Claude Desktop on Windows. Version 5.1231.0 (2026-11-10) changed the app so that it can stop at launch with this message when another program keeps using a file that Claude needs. If Windows is the one starting Claude at sign-in, the app stops without showing any message. The remedy is to close other programs or restart the computer, and then open Claude again.